**Q: I found a `self_hosted_sandbox` folder under the MongoDB example in claude-cookbooks. What is it for?**

The folder `managed_agents/mongodb_on_cma/self_hosted_sandbox/` in anthropics/claude-cookbooks holds the Docker image behind Path B of the MongoDB Atlas cookbook for Claude Managed Agents. The image includes `python3` and `pymongo`, the Python MongoDB driver, which lets the agent query MongoDB from its `bash` tool. It sits in the cookbooks repository because that notebook depends on it. Anyone looking for general-purpose self-hosted sandbox demos should go to the claude-quickstarts repository instead, where `managed-agents/self-hosted-sandboxes` covers Docker and five cloud providers.